A capital letter in a connector's URL path is enough for Claude to block the origins of the websites that an MCP App frames in its view. The same happens if the path includes `%`, `;`, or `//`. In these cases the connector, though added by URL, doesn't count as a custom connector for embedded sites. A lower-case path without those characters avoids this particular block.